`claude mcp list`, `claude mcp get`, and the `/mcp` detail view in Claude Code display an environment variable reference by name, as `${VAR}`, and not as the value it resolves to. In the `/mcp` detail view this applies to the server's URL or command line. The behavior holds for MCP servers in local, project, or user scope, the three levels at which a server can be configured. A server that your organization supplies through the `managedMcpServers` setting is shown differently: these surfaces give only the host of its URL.